Covered Models, a group that includes Claude Opus 5.6, require 30-day data retention on Microsoft Foundry. The exception is for customers who qualify to use these models with zero data retention. A customer who needs zero data retention should ask their account team whether they qualify, and should check this requirement before deploying Claude Opus 5.6.